**`wag` credentials and overlapping server matches**

A `wag` credential is the vault entry for a workload authorization grant, a beta Claude Managed Agents feature that lets an agent call an MCP server as itself. When another credential matches the same server, a `wag` credential follows the same rules as other MCP credentials. This holds for duplicates inside one vault and for matches across several vaults that a session references.